**Zero data retention (ZDR) for Claude Code and Claude Docs**

Zero data retention (ZDR) for Claude Code changes where an organization can use Claude Docs. In organizations that have ZDR for Claude Code, Claude Docs is available in chat and in Cowork, and it isn't available in Claude Code. Claude Docs itself isn't covered by zero data retention, so the organization's ZDR for Claude Code doesn't extend to docs made in chat or Cowork.